The Claude Team plan, the business plan for Claude, had its minimum purchase size reduced in a change that Anthropic announced on July 16, 2026. The announcement appeared in the claude.com changelog under the title "Team plans start at two seats." According to that entry, a new Team plan can be bought with as few as two seats. The previous minimum was five seats.